**Q: I've built eval harnesses before. In the Claude Academy code-based grading pattern, how do the syntax validators score output? Is there partial credit for nearly valid code?**

Each validator has only two outcomes. It strips the output with `text.strip()`, tries to parse it as its format, and returns a perfect score of 10 if parsing succeeds. If parsing raises an error, the syntax is invalid and the validator returns 0. Code-based grading means using a program to check the format and syntax of code that Claude generates, and the pattern has one Python validator each for JSON, Python and regex. All three share the shape of this JSON version:

```python
import json

def validate_json(text):
    try:
        json.loads(text.strip())
        return 10
    except json.JSONDecodeError:
        return 0
```